**Briefing: questions about nCino Mortgage LO MCP**

*What is it?* It is a plugin listed in the Claude marketplace under the line "Manage nCino Mortgage pipeline with Claude". It is meant for loan officers.

*Does connecting it require development work?* The listing says that no custom integration code is needed. The plugin is built on the Model Context Protocol (MCP), which the listing describes as open.

*How is it secured?* The listing names OAuth 2.0 and PKCE.

*Whose permissions apply when Claude acts through the plugin?* The user's own apply. According to the listing, every action runs against the user's existing permissions.

*Is there a record of what was done?* Yes, by the listing's account: every action goes into the audit trail, and the plugin is described as "fully audited".

*Does it cover partners as well as loans?* It has seven partner tools. Two read partner records: `ncino_mortgage_get_partner` and `ncino_mortgage_list_partners`. Two create or change them: `ncino_mortgage_create_partner` and `ncino_mortgage_update_partner`. A further pair, `ncino_mortgage_enable_partner` and `ncino_mortgage_disable_partner`, enables and disables partners, and `ncino_mortgage_send_partner_invite` sends an invite.

*What about AUS?* Two tools have AUS in their names. One is `ncino_mortgage_run_aus`, which runs it, and the other is `ncino_mortgage_fetch_aus_history`, which fetches its history. Because the listing's permission and audit statements cover every action, they apply to the partner and AUS tools too.